Not every project at Rosa's agency streams to a browser. One client wants replies posted to a text channel, another wants a terminal demo, and a third wants a report generated every morning.

The `/scaffold-commerce-agent` command (commerce-builder plugin, `anthropics/commerce-agents`) defines a shell, the program wrapped around the agent, for each case. A buffered shell returns one turn's events, less `ui_partial`, in one response, and a channel posts it. The console prints each `ui` event as a labeled block. A scheduled shell follows `run_morning_digest.py`, found in `merchant-agent/managed-agents/scheduled-digest/`.

The runtime path is another choice. If a client builds on the Agent SDK, the project uses the role's `make_options`. If it chooses Managed Agents, the project uses the role's `managed-agents/` directory and `scripts/deploy_managed_agent.sh`.